**Q: How long does a session container hang around after the agent finishes replying in the MongoDB cookbook's self-hosted sandbox?**

About a minute, under the SDK's default idle policy, which the self-hosted sandbox of the MongoDB Atlas cookbook for Claude Managed Agents keeps. Each container exits 60 seconds after a `session.status_idle` event with `stop_reason: end_turn`. If any other event arrives, the clock resets. Once the container exits, Docker's `--rm` flag removes it. The per-session volume is not removed along with it and stays in place for the next message in that session.